**When "look at these and help me" gets vague results**

A recruiter named Dana types "go through the applicants and tell me what you think" and receives something she can't use in her hiring meeting. The request left Claude guessing about the output, the material and her priorities.

A good Claude Cowork prompt does three things. It names the deliverable, which is the thing to be produced. It names the inputs, which are the materials Claude should draw on. It also names any additional specifics or nuances Claude needs to get the job done.

Dana's rewrite covers all three: "Produce a ranked list with notes per candidate. Use the résumés in the Warehouse Lead folder. Weight night-shift experience heavily, because the role moved to nights last month." The first sentence is the deliverable, the second is the input, and the third is the nuance only she knew.